In-process, sidecar and remote service are the three deployment models that the Model Context Protocol (MCP) Interceptors Working Group names for interceptors. Its charter of 2026-04-21 counts demonstrated interoperability across these models as a success criterion. Interceptors are a proposed MCP primitive, either validators that return pass/fail decisions or mutators that transform context payloads. The group intends them to be discoverable and invocable through MCP's existing JSON-RPC patterns across these deployment models.